Nudging Claude Sonnet 5.5 to reason before it emits a JSON answer takes two things together. First, the Claude API request should use adaptive thinking, because a tool-free request under `between_tools` (the mode with no up-front thinking) gets no thinking regardless of what the prompt says. Second, the system prompt should close with a short instruction, which raises how frequently thinking happens ahead of the answer. That closing instruction reads `Think the problem through before you answer.`